**Q: Why do some of our Claude for M365 spans have an email and organization ID while others have no user information?**

The sign-in path decides it. On the `agent.query` span (the root span for each user turn, sent to your OpenTelemetry collector), six attributes are sent only with a Claude account or Claude for Government sign-in: `user.email`, `user.bucket`, `user.account_uuid` (Claude account UUID), `organization.id` (Claude organization UUID), `org.rate_limit_tier` (subscription tier), and `org.type`.

Two exceptions apply. Members who sign in through the Enterprise Admin Console get only `user.email`, `user.bucket`, and `user.account_uuid` from that set. Claude for Government sign-ins never get `org.rate_limit_tier`. Other direct-provider deployments on Bedrock, Vertex AI, Foundry, or a gateway carry no Claude user identity.